**Write tool with Claude Opus 4.6, Claude Haiku 4.5, and older models**

Claude Code's Write tool, which creates or overwrites files, enforces a read-first rule with Claude Opus 4.6, Claude Haiku 4.5, and older models. These models always require that Claude read an existing file in the current conversation before overwriting it. A Write to an existing file that hasn't been read fails with an error.